An administrator at an architecture firm hasn't had time to update the company's LLM gateway, so he plans to leave one toggle off in Claude Desktop indefinitely. The toggle is **Server-side Auto mode checks** (`inferenceGatewayAutoModeServerChecks`). With it off, Claude Code's built-in safety check reviews Claude's Auto mode actions in place of the model provider.

His plan has an end date. The built-in check ends for all organizations on February 16, 2027, at 10 AM Pacific Time (18:00 UTC), and no setting brings it back. After that, users can see approval requests and refusals for actions that need a review, even on devices where **Server-side Auto mode checks** is off. He can have the gateway pass the provider's review through and test each model. If the gateway or provider can't return verdicts in time, he can turn off **Allow Auto mode** (`autoModeEnabled`), which removes Auto mode from both tabs.